**Q: Need to trace user invites from sending to outcome. Which event names?**

Five activity types in the Compliance API (`GET /v1/compliance/activities`) follow an organization user invite: `org_user_invite_sent`, `org_user_invite_re_sent`, `org_user_invite_accepted`, `org_user_invite_rejected` and `org_user_invite_deleted`. Watch the spelling of the resend event, which has an underscore between `re` and `sent`.

An admin switching member invites on or off for the organization is logged separately, as `org_member_invites_enabled` or `org_member_invites_disabled`. Supply whichever names you need in the `activity_types[]` query parameter. For example, this request returns only the accept and reject outcomes:

```http
GET /v1/compliance/activities?activity_types[]=org_user_invite_accepted&activity_types[]=org_user_invite_rejected
```